Keeping every number explainable and auditable is the benefit that the Conquest MCP Server listing in the Claude marketplace attributes to how its calculations are handled. By the listing's account, the math is done by an AI expert system that belongs to Conquest. That system goes by the name Strategic Advice Manager®, or SAM for short.